# Troubleshooting: "One developer is using up our Claude Enterprise allowance"

**Symptom.** An admin on the Claude Enterprise plan notices that one engineer runs Claude Code far more than anyone else. The admin worries that this person is draining a shared pool of tokens and that colleagues will soon hit a cap.

**First check: which kind of Enterprise plan is it?** Usage-based Enterprise plans, which include the single Enterprise seat, have no usage limits at the plan level or at the seat level. They also come with no included token allowance, since usage is billed on actual consumption and is not capped at a fixed amount. The exception is a seat-based Enterprise plan with Standard and Premium seats, where usage limits do apply. The rest of this entry covers usage-based plans only.

**Diagnosis.** On a usage-based plan, the shared pool that the admin has in mind does not exist. Nothing is allocated to the team in the first place, so the engineer's heavy use takes nothing away from other members. What the activity does affect is cost: each member's usage is metered and billed to the organization at API rates, so a busy user raises the organization's bill.

**Fix.** Treat the situation as a cost question and use spend limits, which are limits that admins set to manage costs. They exist at two levels:

- An individual user spend limit addresses what one person, such as this engineer, can spend.
- An organization spend limit addresses the total across all members.

These limits are the tool for cost predictability on a usage-based Enterprise plan, because the plan itself imposes no usage cap.